**How to turn Claude Code work into a page, a design, or a doc**

Artifacts are available in Claude Code on every plan that includes Claude Code. There are three things you can produce from a session.

**Publish session output.** Claude Code can publish what a session produces as an artifact: a live, interactive page at a private URL. The page updates in place while the session continues, so the same URL shows the newer content as Claude works. Good candidates include:

- a pull-request walkthrough with annotated diffs
- a dashboard built from session data
- an investigation timeline that fills in as the work proceeds

For example, while tracing a failing build, you could ask Claude Code to publish the investigation as a timeline and watch it grow.

**Make a design.** Claude Design has its own command in Claude Code:

```
/design
```

**Make a doc.** Ask Claude for one in plain words, for instance a write-up of the change you just finished. Where it appears depends on how you run Claude Code. On desktop, the doc opens in the side panel. In the terminal, Claude gives you a link that opens it on the web.

**Share the result.** Every artifact starts private to the person who made it. A reviewer won't see your pull-request walkthrough just because it exists at a URL; you share the artifact when you want others to open it.